**How do I list only the failed triggers of a Managed Agents deployment?**

Filter its deployment runs with `has_error`. In Claude Managed Agents (beta header `managed-agents-2026-04-01`, set automatically by the SDK), a deployment run records each trigger attempt. Python:

```python
# All runs
for run in client.beta.deployment_runs.list(deployment_id=deployment.id):
    print(run.created_at, run.session_id or run.error.type)

# Failures only
for run in client.beta.deployment_runs.list(deployment_id=deployment.id, has_error=True):
    print(run.created_at, run.error.type, run.error.message)
```

The TypeScript SDK uses `deploymentRuns`:

```typescript
for await (const run of client.beta.deploymentRuns.list({
  deployment_id: deployment.id,
  has_error: true,
})) {
  console.log(run.created_at, run.error?.type, run.error?.message);
}
```

Over raw HTTP, call `GET /v1/deployment_runs?deployment_id=...&has_error=true`. Successful runs carry a `session_id`, while failed ones carry an `error` whose `type` and `message` explain why the session wasn't created.